A neuroscience postdoc has trained a model on a brain tissue slide and wants to group spots by what the model learned, then see where those groups fall on the tissue. The Bio-Research plugin in Anthropic's GitHub repository anthropics/knowledge-work-plugins covers this in its scvi-tools skill, in the file `spatial_deconvolution.md`. Her model is resolVI, which learns spatially-aware representations from spatial data. She stores its latent representation in `obsm` under `X_resolVI` and points the neighbor step at it with `use_rep`, so clustering rests on that spatial representation. UMAP follows, then Leiden clustering at resolution 0.5, and squidpy draws the clusters on the tissue.

```python
adata.obsm["X_resolVI"] = model.get_latent_representation(adata)
sc.pp.neighbors(adata, use_rep="X_resolVI")
sc.tl.umap(adata)
sc.tl.leiden(adata, resolution=0.5)
sq.pl.spatial_scatter(adata, color="leiden")
```